**The 50-event request limit in self-hosted Claude Managed Agents 0.20.0**

The 50-event limit caps how many events a client can send in one request to self-hosted Claude Managed Agents 0.20.0. A batch of 50 is within the limit, while anything larger returns a `400` error. Split larger batches across several requests: 120 events, for example, can go out as batches of 50, 50 and 20. Update such clients before the maintenance window when you upgrade from 0.18.0 or an earlier release.